The Claude API's advisor tool, which is in beta, is a server-side tool. The client application lists it in the request and never executes it. A tool that a developer implements needs a round trip, in which the application runs the tool and returns the outcome to Claude in a `tool_result` block. The advisor tool has no such round trip, so the application sends no `tool_result` for it.